The term "enforcement action" covers two measures on Claude Platform, a restriction and a ban, and either one attaches to a single user profile, the record you create for an end customer. For as long as the action is open, Anthropic can refuse some or all of the inference requests that carry that profile's ID. Requests for the rest of your end customers aren't affected by it.